**Pause vs. archive on a deployment: same thing with a different label?**

No, only one of them can be undone. Both stop a Claude Managed Agents scheduled deployment (beta) from starting sessions on its cron schedule. Pause is reversible, and unpause brings the schedule back. Archive is terminal: the schedule ends, and the deployment can no longer be modified afterward.

```python
# Python SDK
client.beta.deployments.pause(deployment.id)    # reversible
client.beta.deployments.unpause(deployment.id)  # undoes the pause
client.beta.deployments.archive(deployment.id)  # terminal
```

The raw HTTP form of archive is `POST /v1/deployments/{deployment_id}/archive`, sent with the `managed-agents-2026-04-01` beta header. If there is any chance you will want the job running or editable again, choose pause.